**Q: I was looking at the Mercury plugin in the Claude marketplace. Mercury is an FDIC-insured bank, right?**

No. The Mercury plugin's listing states: "Mercury is a fintech company, not an FDIC-insured bank." The banking services come from two other institutions, Choice Financial Group and Column N.A., which the listing identifies as Members FDIC. The company whose account you connect to Claude through the plugin is therefore distinct from the institutions that provide the banking services. The plugin itself connects a Mercury account to Claude for analyzing finances, organizing transactions, and setting up payments and transfers for approval in Mercury.